An administrator is mapping funding for four offices that use Claude. Three of them are happy to draw on one pot of money. The fourth would like to be paid for half from that pot and half from another.

Claude for Government supports the first arrangement and not the second. Each office here is an organization, and a billing account is where the agency's credits and seats live. Every organization is linked to exactly one billing account, so the fourth office can't be split across two. Sharing in the other direction is allowed: several organizations can use the same billing account, or each organization can have its own. The three offices can share one account, and the fourth either joins them or links to a different one. Anthropic sets up the billing accounts with the agency.